**Finding every tool with an MCP App on a server**

To learn which of a server's tools ship an MCP App UI, the MCP Inspector CLI can check all of them while connecting just once. It emits one line per tool in NDJSON (newline-delimited JSON), and no `--format` value changes that shape. Only the one-tool probe, `tools/call --app-info`, is reshaped by `--format json`. The all-tools probe is the combination of `--method tools/list` and `--app-info`:

```bash
mcp-inspector --cli node build/index.js --method tools/list --app-info | jq -c 'select(.hasApp)'
```